After moving an agentic coding product from Claude Fable 5.1 to Claude Fable 5.2, a team might notice subagents being used to review work the main model just did. Anthropic observed exactly this difference on identical tasks: the older model did not do such self-review through subagents, while Claude Fable 5.2 did. The behavior showed up at higher effort levels such as `xhigh` and `max`.